Managed settings are Claude Code settings deployed by your organization. They take precedence over every settings file and every `--settings` value, apart from some exceptions. CLI flags are another source of overrides: flags such as `--permission-mode` or `--settings` override `settings.json` for that session. Environment variables are less uniform. Some take precedence over their equivalent setting, but this varies, so each variable has to be checked individually.